**One key for the whole sales team**

To save setup time, Gabriela gave all forty sales representatives the same HubSpot key, placed in the `headers` of the server's `managedMcpServers` entry. The key reaches every region's accounts, and she wants representatives to confirm each lookup.

In Claude Desktop on 3P, version 20.3155.0 or later, read-only tools with no policy entry on recognized MCP servers, including HubSpot's own, run without a prompt in the Claude tab. With a shared key in `headers`, Claude can read whatever that key lets these tools read, without asking the user.

Before devices update, Gabriela does one of two things. She can set a tool, or `"*"` for all the server's tools, to `"ask"` in the entry's `toolPolicy`, which also applies in Auto mode. Or she can set `mcpPersistentAlwaysAllowEnabled` to `false` for every server, so Claude asks except in Auto mode and bypass permissions mode.